To check whether its harness ever rewrites history, a quiz-authoring platform replays saved Claude Fable 5.2 conversations through the Message Batches API and counts the failed items. The count is zero, and the team nearly declares the harness clean.

That result proves little. The history-editing check flags a thinking block when the system prompt, tool list or an earlier message changed after it was produced. In the Message Batches API, with `prefix_mismatch_behavior` unset, the failing blocks are dropped or, on some models, can be let through, and the item does not fail.

A batch item comes back as `errored` for a history mismatch only when the setting is explicit:

```
thinking.block_binding.prefix_mismatch_behavior: "error"
```

The field needs the beta `thinking-binding-controls-2026-08-01`; without that header it draws a 400 ending `block_binding: Extra inputs are not permitted`. Rerunning the audit with `"error"` set makes mismatched conversations show up as failed items.